**Four questions about secrets in Claude Managed Agents**

*Where does an agent's secret live?*
It lives in a vault. Claude Managed Agents, which is in beta, provides vaults as containers for credentials that Anthropic manages on the developer's behalf. A vault accepts two families of them: MCP credentials and `environment_variable` credentials.

*Is a vault the same thing as a credential?*
No, they are two levels of one hierarchy. A credential is a single secret, and a vault is the resource that holds it. The URLs reflect this nesting, because every credential endpoint begins with the ID of the vault that contains the secret:

```
/v1/vaults/{vault_id}/credentials
```

Code that works with a credential therefore needs the `vault_id` as well as the `credential_id`.

*Which kinds of MCP authentication can be stored?*
There are two. One is an OAuth credential, which comes with auto-refresh. The other is a static bearer token. A developer whose MCP server uses OAuth stores the first form, and a developer who was handed a fixed token stores the second.

*How does a session get to use a vault?*
The vault is attached to the session with the `vault_ids` parameter. The values in that parameter identify vaults, so the unit of attachment is the vault and not the individual secret. For example, a developer who has stored an OAuth credential for one MCP server and a bearer token for another in the same vault passes that one vault's ID in `vault_ids`.